A developer is writing the model picker for an internal writing tool and fills in a comparison table of what each option requires. The row for data retention is blank for Claude Fable 5.1, and a teammate guesses that the newer version dropped the rule that Claude Fable 5 had.

The rule carried over. Claude Fable 5.1 (`claude-fable-5-1`) and Claude Mythos 5.1 (`claude-mythos-5-1`) both require 30-day data retention, just as Claude Fable 5 does. Neither is available under zero data retention unless Anthropic expressly authorizes it.

The table should list 30-day retention for all three models. An upgrade from Claude Fable 5 to Claude Fable 5.1 leaves the retention requirement the same, and an organization under zero data retention can use these models only with Anthropic's express authorization.